**What requirements does a policy review system have to meet, according to Anthropic's content moderation cookbook?**

The "Content policy enforcement with Claude" cookbook names three constraints. First, decisions have to be consistent, so two identical submissions can't get different answers. Second, rejections have to be explainable, because the people who submitted the content appeal and regulators ask questions. Third, whatever enforces the policy has to change safely, since the policy itself keeps changing. The cookbook's examples of such changes are a new state regulation and a new category of scam.